**Q: I'm new to this. I want to write some rules just for Claude's pull request reviews. Where do they go, and which setting do I switch on so Claude finds them?**

Put them in a file named REVIEW.md and add it to the root of your repository. There is no setting to switch on: Code Review for Claude Code auto-discovers REVIEW.md at the repository root, and no configuration is needed.

REVIEW.md is the file for review-specific rules, such as team style guidelines or things that Claude should always flag or skip. Its rules are added on top of the default correctness checks. Code Review runs on GitHub pull requests, is available on Team and Enterprise plans, and isn't available for organizations with zero data retention enabled.